**Q: Some of my long Claude responses stop at a limit before they're finished. Does the Java SDK give me a way to pick up where the response left off instead of starting over?**

Yes, as a beta. Version 3.27.0 of the Anthropic Java SDK (anthropic-sdk-java), released on 2026-12-22, added support for resumption, which continues a response that stopped at a limit. Two things are needed: send the `resumption-2026-10-08` beta with the request, and enable `resumption`.

The same release added server timeouts. The `server_timeout_minutes` setting controls how long the server works on a request.

One side effect to watch for when you upgrade: in the beta types, `stop_details` became a union in 3.27.0, so check its type before reading a refusal's fields.